A freelance developer building a remote guitar-lesson app asks for the camera-and-microphone stream as soon as his page loads, and gets `undefined` back. According to the video-sdk/web skill in the Zoom plugin (in the partner-built folder of Anthropic's knowledge-work-plugins repository), this is a matter of timing. In the Zoom Video SDK for Web, `getMediaStream()` only works after `join()` completes, because the stream object is not available until the session has been joined.

His fix is to move the `getMediaStream()` call so that it runs once `join()` has finished, not merely started. This matches the skill's five-step order: create the client, initialize the SDK, join the session, get the stream, then use features. The skill lists this symptom among its most common problems.